**Am I right that the theorems cited in a math-proof `proof.md` come from the model's memory rather than from looking up papers?**

Yes. Anthropic's math-proof plugin for Claude Code has two skills, `/math-proof:solo` and `/math-proof:siege`, and both end by writing a `proof.md` file. In either case that file is the model's own account, and any result it cites from the literature is quoted from memory. Both skills also switch off Claude Code's web tools for their run. The plugin's README therefore warns users to read `proof.md` critically, whichever of the two skills produced it.